**Q: Do I always need a GitHub token to mount a repo in a Managed Agents deployment? And where does the code land?**

Only private repositories require one. In the `resources` array of the Claude API's beta `POST /v1/deployments` endpoint, a `github_repository` entry takes the repository's GitHub `url` and an `authorization_token`, which is used to clone it. For a public repository the token is optional. Unless you set `mount_path`, the repository appears in the session's container at `/workspace/<repo-name>`.

```json
{
  "type": "github_repository",
  "url": "https://github.com/example/billing",
  "authorization_token": "YOUR_GITHUB_TOKEN"
}
```

With this entry the agent finds the code at `/workspace/billing`. Add a `mount_path` value if you want it somewhere else in the container.